On Team and Enterprise plans, an admin has to turn on Anthropic's research app for scientists. Pro and Max plans are also included in the beta, and the supported operating systems are macOS and Linux. Those are the availability terms that Anthropic gave on June 30, 2026 for the Claude Science beta.